Claude Code self-hosted environments, which execute cloud sessions on infrastructure an organization operates, are unavailable to two groups of organizations. One group is organizations with Zero Data Retention enabled. The other is organizations with the HIPAA configuration applied. These exclusions hold in addition to the plan condition: the feature is a public beta for Team and Enterprise organizations and is off by default.